Before a small design studio adds anything to Claude, its office manager likes to write down what the addition contains and which outside address it reaches. A colleague has asked for a way to put mock-up pages online, so she looks at Build Once AI Pages, a Claude marketplace plugin that publishes and hosts web pages from an AI.

Under "What's included," the plugin's listing shows two components. The first is a connector named Buildonce, which connects to mcp.buildonce.ai. The second is a skill named publish-and-host, described as publishing and hosting a web page made in the conversation at its own Build Once address. Her note therefore has two lines: Buildonce with the address mcp.buildonce.ai, and publish-and-host for the publishing task.